Session errors in the Zoom Video SDK occupy the 3000+ range, and the Zoom plugin's "Common Issues" guide for Windows gives a solution for six of them. Session_Join_Failed (3001) calls for checking the session name and token. Session_No_Rights (3002) calls for checking permissions. Session_Already_In_Progress (3003) is solved by leaving first, and Session_Reconnecting (3005) by waiting for the reconnect. Session_Need_Password (3008) requires providing the password, and Session_Password_Wrong (3009) requires checking it.